Corrections in a Claude API conversation go in the next message. When an earlier message turns out to be wrong, the app keeps it exactly as it is in the conversation's list. Suppose Leo, a clothing shop customer, realizes that he gave the wrong order number for his rain jacket. His first message stays unchanged, and he gives the right number when he writes again.